Approval of an OpenShell proposal can land before the local sandbox has observed the policy reload. In that case NVIDIA's Policy Advisor guide (v0.1.2) allows one more `/wait` with `timeout=30`, after which an unchanged answer is reported to the user, with no blind retry and no tight loop. If the merged policy is already loaded, the original action is retried. A repeat `policy_denied` suggests the rule may not match, so the denial is read again, while other failures are reported. The response field separating the two cases is `policy_reloaded`.